The Feature Factory, the subagent development pipeline that Twilio's Michael Carpenter built with Claude Code, moved from supervised to autonomous operation in stages. Carpenter said the change took 23 design decisions and 40 days. On day one he had human approval gates after every pipeline phase, which meant six interruptions per feature. By day 45 the system ran headless: no human in the loop, real phone calls, real validation.